Printing Claude's text only when the request was really answered takes one conditional in the Anthropic Python SDK. The loop over `response.content` lives in the `else` branch, so partial output from a declined request never prints. The other branch guards against a missing `stop_details` object and a missing explanation, ending at "This request was declined." if needed.

```python
if response.stop_reason == "refusal":
    details = response.stop_details
    explanation = details.explanation if details else None
    print(explanation or "This request was declined.")
else:
    for block in response.content:
        if block.type == "text":
            print(block.text)
```

Here `response` comes from `client.messages.create(...)`, and the pattern is refusal handling keyed on `stop_reason`.